# How checkpointing works in Claude Code

Claude Code keeps track of the edits Claude makes to your files while you work, and it does so automatically. The feature is called checkpointing, and its unit is the checkpoint: a restore point for the files Claude edits. Undoing edits starts from the rewind menu, which opens when you run `/rewind` or its alias `/undo` inside the session.

**When checkpoints are created.** Each prompt you send that starts a turn produces a new checkpoint. The changes being tracked are those made by Claude's file editing tools.

**How many are kept.** File snapshots exist for the 100 most recent checkpoints in a session. In a very long session, the earliest checkpoints fall outside that window.

**What happens across a resume.** Checkpoints are saved together with the conversation. If you leave a session and resume it later, `/rewind` still works there.

**How long snapshots last.** Claude Code removes a session's file snapshots during its retention sweep, the cleanup that deletes session data by age. By default this happens about 30 days after the session last saved a snapshot. A rewind to a checkpoint whose snapshots have been deleted can fail with this message:

```
No files were restored
```

Setting `cleanupPeriodDays` keeps snapshots for longer.

Two separate limits therefore affect whether an old checkpoint can restore files. One is a count, the 100 most recent checkpoints in the session, and the other is an age, about 30 days by default since the session's last saved snapshot.